An Enterprise Admin API key is the credential that the beta project tag endpoints of Claude Enterprise require. The primary owner creates it in claude.ai, in the organization that holds the projects to be tagged. A scope, meaning a permission on the key such as `write:project_tags`, can't be added to an Admin API key later. Ask for every scope that you need when you request the key.